**I'm writing my first MCP client. In what order do I talk to a server to use one of its prompt templates?**

In the Model Context Protocol (MCP) specification version 2026-07-28, the prompt flow has two steps. The first is discovery: your client sends `prompts/list`, and the server returns its list of prompts. The second is usage: your client sends `prompts/get` for a specific prompt, and the server returns that prompt's content.

A usage request looks like this:

```json
{
  "jsonrpc": "2.0",
  "id": 2,
  "method": "prompts/get",
  "params": {
    "name": "code_review",
    "arguments": {
      "code": "def hello():\n    print('world')"
    }
  }
}
```

This example omits the `_meta` request metadata for brevity. Every real request must include the required `_meta` fields.